Your proxy, the part of a Claude Enterprise MCP tunnel that decrypts requests and forwards them to MCP servers, does not authenticate whoever calls it. Any process able to reach the proxy can therefore reach your MCP servers, and that includes callers within your own network. The tunnel's TLS session from Anthropic to the proxy doesn't prevent this threat, so require OAuth on each MCP server.